**Rate limit when registering a token endpoint in Claude Tag**

Registering an authorization server's token endpoint in Claude Tag's **Federated agent access** never triggers the connection check used for gateways. An admin who gets rate limited during that registration has therefore hit a general request limit rather than the check's limit. Retrying after the stated waiting time is the remedy. In the **Connect an authorization server** dialog, this limit is worded "Too many attempts in a short time."